**The `/fast` dialog in Claude Code used to say "(research preview)" when I was on Opus 5.5, and now it's gone. That was an intentional change, wasn't it?**

It was intentional. Claude Code 2.1.304 removed the "(research preview)" label from the title of the `/fast` dialog on Opus 5.5, and the removal is listed in that version's changelog. The entry concerns the dialog's title, and Opus 5.5 is the model it names. On 2.1.304 with Opus 5.5, a `/fast` dialog title without that label is what you should expect to see.